# Code review: a launch script for Claude Code agent view

A teammate submitted this script to open agent view, the research-preview screen for dispatching Claude Code background sessions, behind a gateway:

```bash
export ANTHROPIC_BASE_URL="$GATEWAY_URL"
export CLAUDE_CODE_EXTRA_BODY="$BODY_OVERRIDE"
export PATH="$HOME/tools/bin:$PATH"
claude agents --effort ultracode
```

**Line 1.** This needs v2.1.203 or later, and conditions apply. That release passed a gateway `ANTHROPIC_BASE_URL` from the dispatching shell to sessions dispatched from it into that same directory, provided the supervisor (the process that starts and restarts background sessions) shares that gateway environment. Earlier versions dropped the URL while keeping the API key exported next to it.

**Line 2.** The request-body override began reaching background sessions in v2.1.206. On older versions the export was ignored by those sessions.

**Line 3.** Version 2.1.203 started applying the dispatching shell's `PATH` to each session's worker, so the added directory carries over on that release and later.

**Line 4.** `claude agents --effort` began accepting `ultracode` in v2.1.210. Before then the value was silently dropped, so the script would give no sign that the flag had no effect.

**A related note.** Sessions can also inherit effort from the `effortLevel` setting. In v2.1.203 an inherited effort began following later edits to that setting, where it had previously been fixed at dispatch.

**Verdict.** The newest dependency is line 4, so add a comment stating that the script requires Claude Code v2.1.210 or later, and describe the same-directory and shared-environment conditions for the gateway URL.